**What's the definitive list of changes when an Anthropic SDK jumps a major version?**

*I maintain a library that depends on the SDK. I'd rather not reconstruct the changes from blog posts and commit history.*

Use the SDK's major-version upgrade guide, which is kept in the SDK's own GitHub repository. It is the authoritative change list for upgrading the SDK package itself across a major version.

Note the scope: this guide is about the version of the SDK package that your code depends on. Moving to a different Claude model is covered separately, by per-model migration guides.

For the Anthropic Python SDK, the guide for going from 0.x to 1.x is at `https://github.com/anthropics/anthropic-sdk-python/blob/main/MIGRATION.md`. It lists the breaking changes with before/after code, the new minimum Python version and the upgrade command.